# Giving a subagent instructions before its first prompt

To make sure a Claude Code subagent has certain guidance from the outset, have a hook supply the text as the subagent starts. The string lands in the subagent's context ahead of its first prompt. You do this from a `SubagentStart` hook by returning the `additionalContext` field, as shown below. The same hook has no way to stop subagent creation, so it can shape the subagent's context but not veto it.

```json
{"hookSpecificOutput": {"hookEventName": "SubagentStart", "additionalContext": "Follow security guidelines for this task"}}
```